**`BetaNodeFilePolicy` and `BetaLocalFilePolicy` look at the SDK's own disk**

`BetaNodeFilePolicy` (TypeScript) and `BetaLocalFilePolicy` (Python) confine uploads and downloads for Claude's browser toolset, currently in beta. Every path they check is looked up on the filesystem of whichever process runs the SDK. A browser that shares this filesystem is protected. A remote browser with a filesystem of its own is not protected at all, and it calls for the toolset's setup for remote and hosted browsers in place of these classes.